**Getting this when I set the permission mode: `Cannot set permission mode to auto: auto mode unavailable for this model`. Why?**

The model that is currently active in your session is one that auto mode doesn't support. In the Claude Agent SDK, `set_permission_mode("auto")` and `setPermissionMode("auto")` both fail with that error for as long as an unsupported model is active. Auto mode (`auto`), in which a classifier model allows or blocks actions such as shell commands and network requests, has model and provider requirements.

One way to hit the error is to try re-enabling auto mode right after a model switch dropped the session to `default` mode. The fix is to change the model first: move the session to a supported model, for example with `set_model()` or `setModel()`, and then repeat the permission mode call.